**Questions and answers on combining skills with MCP**

These answers follow Anthropic's article "Extending Claude's capabilities with skills and MCP servers" (December 19, 2025). Model Context Protocol (MCP) servers give Claude access to external systems, services and platforms. Skills give Claude the context it needs to use those connections.

**Do skills make MCP unnecessary?**

No. Anthropic's position is that each solves a separate problem. Connectivity to external tools and data comes from MCP, and the procedural knowledge for using it effectively comes from skills. Anthropic adds that most powerful workflows rely on both.

**Is a skill limited to one MCP server?**

It is not. One skill can coordinate several MCP servers at once. Anthropic illustrates this with a technical competitive analysis skill, which might look through Google Drive for internal research, pull competitor repos from GitHub, and collect market data via web search.

**Can several skills share a single server?**

Yes, and a skill can increase the value a team gets from one MCP connection. Notion demonstrates the pattern by offering separate skills for meeting prep, research, knowledge capture and spec-to-implementation.

**What is the first step toward using both?**

Anthropic's getting-started advice is brief: "Connect an MCP server, then add a skill that uses it." The connection comes first in that sequence, and the skill follows.